**`blocked_domains` refuses the same hosts as `allowed_domains`**

`blocked_domains` is no more lenient than `allowed_domains` about what may be listed for `web_search` and `web_fetch` in Claude Managed Agents (beta header `managed-agents-2026-04-01`). Neither list accepts:

* IP addresses: IPv4, IPv6, bracketed, or numeric shorthand such as `127.1`
* Single-label names such as `intranet`
* `localhost`
* Hosts ending in `.localhost`, `.local`, `.internal`, `.localdomain` or `.invalid`

For an IP address, use the site's domain name. For a single-label name, use a full domain such as `example.co.uk`.